**Can deferred definitions be dropped from later requests?**

No. An agent with 200 tools, most of them loaded on demand, still sends all 200 complete definitions in `tools` each time it calls the Claude API. The search runs server-side against those definitions, and the API also uses them to turn each `tool_reference` block (a pointer to a discovered tool) into a full definition. The saving appears in the context window and not in the request body, because the context window is what `defer_loading` controls. This applies to tool search on Claude 4.5 and later models.